`role: "user"` on a message in a remote session transcript is not evidence of human authorship. The Compliance API, whose session endpoints serve only Claude Enterprise organizations, can return two kinds of non-human content under that role: posts an app made through a person's Slack account, and answers Claude gave in that person's own session. A missing `delivery` object, the object that explains how a message arrived, does not settle the question, because a `user` message without one may still not be from a person.